**Surely putting Claude Fable 5.2 in charge of the subagents beats Opus as the lead? It's the frontier model.**

That swap didn't pay on Anthropic's internal defect-search benchmark. With Claude Sonnet 5.5 subagents doing the bulk work, Claude Fable 5.2 as orchestrator in place of Claude Opus 5.5 cost 19% more and scored about the same.

Fable 5.2's higher scores came when it worked alone. Across effort levels from `low` to `high`, Claude Fable 5.2 alone scored:

- 3.2 to 7.5 points higher than it did with Claude Sonnet 5.5 subagents, for 2.2 to 3.4 times the cost
- 1.6 to 5.9 points higher than Claude Opus 5.5 alone at `high`, for 1.5 to 2.4 times the cost